Yesterday a game developer asked Claude Code to refactor a save-file loader, and it set off a long run of activity. Her team lead, Owen, tries to reconstruct what that one request did by guessing a time window in the exported logs, but neighbouring work keeps slipping in.

One submitted prompt can cause several API calls and tool runs, and Claude Code's OpenTelemetry events tie them together with the `prompt.id` attribute. It is a UUID v4 that links all events produced while processing a user prompt.

Owen finds the `user_prompt` event for the refactor, copies its `prompt.id`, and filters his events on that value. The result holds the `user_prompt` events, any `api_request` events and any `tool_result` events that occurred during that processing. More than one `user_prompt` event may appear. Events are exported when `OTEL_LOGS_EXPORTER` is configured.